**I'm new to Claude projects and my list is already a mess. Some are finished, but I might want to look at them again. What should I do with those?**

Archive them. Archiving is how you organize Claude projects and declutter the project list, and it suits your case well: it's particularly useful for completed projects, and for ones you aren't actively working on but may need to reference in the future.

An archived project isn't gone. It appears at the bottom of your main projects list, and you can still access its conversations. You can also unarchive it to make it active again. One limit to know is that a project can't be deleted while archived; you'd have to unarchive it first.